**Aren't the lower effort levels just a soft hint?** I figured Claude Sonnet 5 would still think harder and do extra work whenever a task seemed to need it.

**Answer:** Treat them as real limits. Claude Sonnet 5 respects the effort parameter (the setting that trades intelligence against token spend) strictly, and most of all at the low end. At `low` and `medium`, it scopes its work to what you asked for and doesn't go beyond the request. Ask it to fix one function, and you should expect the work to stay on that function. This behavior is good for latency and cost. The drawback appears at `low`: on moderately complex tasks there is some risk that Claude Sonnet 5 under-thinks the problem.